A junior developer at a law office keeps contracts in loose Python variables and wants one object that holds them with their summaries for later question answering. The Claude Cookbook guide "Summarization with Claude" (August 7, 2024) provides this structure as the class `LegalSummaryIndexedDocuments`. It implements Summary Indexed Documents, a Retrieval-Augmented Generation (RAG) approach that ranks whole documents by their summaries. The constructor takes a Claude client and keeps `self.documents`, a list of dicts, and `self.summaries`, a list of strings:

```python
class LegalSummaryIndexedDocuments:
    def __init__(self, client):
        self.client = client  # Claude client
        self.documents: list[dict[str, str]] = []
        self.summaries: list[str] = []

    def add_document(self, doc_id: str, content: str):
        self.documents.append({"id": doc_id, "content": content})
```

He calls `add_document` once per contract with an ID and the text. The class's `generate_summaries` method then fills `self.summaries` using `claude-sonnet-5-5`.